"I tried it once and it worked," reads the note attached to a verb-drill add-on for a language tutoring app built on Claude. The reviewer needs something more repeatable to ask for.

The add-on is an Agent Skill, and enterprises should require its author to submit an evaluation suite of 3–5 representative queries. The suite covers three kinds of case: the Skill should trigger, the Skill should not trigger, and the request is an ambiguous edge case. For this Skill, four queries could do it:

- Should trigger: "Give me ten past-tense drills in Italian."
- Should trigger: "Quiz me on irregular Spanish verbs."
- Should not trigger: "When does my subscription renew?"
- Ambiguous: "Why is this verb spelled differently here?"

The reviewer returns the submission until a suite like this accompanies it.